A brewery's lab software, written in Go, gives Claude tools through the SDK's automatic loop. The team now plans to define its batch analysis tool as one of the Claude API's async tools and is looking for the right way to register it there.

There isn't one. The Go SDK's tool runner (`BetaToolRunner`, beta), which handles the tool use loop automatically, doesn't support async tools. They need a manual loop, meaning that the developer's own code drives the requests and runs the tools. A second warning follows: the standard manual loop, which defines tools with `ToolParam`, checks `StopReason`, executes tools and feeds `tool_result` blocks back, isn't the template to copy. The loop must follow the separate async-tools pattern. Parts of the lab software that use no async tools can remain on the tool runner.